**Which connection string does `pg_dump` use for self-hosted Claude Managed Agents on Kubernetes?**

*I've run plenty of Postgres backups. Before upgrading, I assume I paste `database.url` from our server values file as is, credentials included?*

Not quite. Look first for `migrate.database.url` in the server values file (`cma-server-values.yaml`). If it's set, that is the string to use. `database.url` is the fallback for when `migrate.database.url` has no value.

Then make two edits before passing it to `pg_dump -d`:

* **Password:** Remove it from the string. The command prompts you for it. In a default install, you can find the password in the `cma-server-db` Secret.
* **Certificate path:** If the string names a certificate file, change the path to a copy stored on the machine where you run the backup.

These rules cover the pre-upgrade backup on Kubernetes, where `pg_dump` runs on your own machine.